**Annotated event timeline: one workflow run in a Claude Managed Agents session with an outcome (beta)**

The session below has dynamic workflows, so its agent can start a workflow run, and it has an outcome defined. Only the events that matter for detecting completion are listed.

1. **`workflow_run.created`.** The run is open. While it is running, the session stays `running`, and no evaluation for the outcome starts.
2. **`session.status_idle`, stop reason `requires_action`.** This is the only idle a session emits during a running run. It appears when no thread is working and one thread waits on the client. The client answers and work continues.
3. **`workflow_run.status_ended`.** The run is closed, but the agent hasn't yet reacted.
4. **No event.** The server delivers the run's *ending notice* to the agent off the stream.
5. **Events of the agent's turn.** The agent responds to the notice, and these events do reach the client. This turn can start an evaluation, and the agent can also start another run in it.
6. **`session.status_idle`, stop reason `end_turn`.** The session withholds this idle until the notice has been read. If the client finds no run open, the work is done here; if step 5 opened a new run, it keeps following.

**Ways the sequence can differ**
- *A paused run.* It doesn't keep the session `running`, so an idle can arrive while the run is still open, and a client that breaks on idle alone would leave early.
- *An idle the client caused.* One that results from the client's own request, such as an interrupt, doesn't serve as step 6.
- *Archive or termination.* A run ended this way gets no notice and no agent turn, so steps 4 to 6 are replaced by `session.status_terminated`.